**How a main agent tells which subagent fits a request**

With several specialists available, a main agent in the Claude Agent SDK needs some indication of when each should be called. That indication comes from the description field in each subagent's definition. Description is one of three frontmatter fields, beside name and tools, and the subagent's system prompt completes the definition. All of it is written in a single markdown file stored in the `.claude/agents/` directory. For the financial specialist in the Claude Cookbook's Python chief of staff example, that file is `.claude/agents/financial-analyst.md`.